**`sandbox.failIfUnavailable` on a Claude Desktop SSH host**

`sandbox.failIfUnavailable` is a key in the SSH host's Claude Code managed settings. Set to `true`, it keeps Claude Code from starting when the sandbox that those settings turn on isn't running. Without it, Claude Desktop 4.16336.0 or later can report the problem where the Claude Desktop policy has no sandbox of its own, but the session continues after the report and shell commands run outside the sandbox.